**I already poll until the session's status is `idle` before cleaning up. That makes archive and delete safe in every case, right?**

Not while a workflow run is open in the session. In Claude Managed Agents, an open run makes the status an insufficient check, for two reasons. First, `sessions.archive()` or `sessions.delete()` might return a 400 even though the session reports `idle`. Second, an archive that does go through ends the run, which can cut off work you wanted finished. Before making either call, ask the agent to stop its runs, or wait until each run has ended. Your status polling is still useful, because it handles the short lag between the stream's idle event and the queryable status.